A background copy of a Claude Code conversation may create its own worktree before it changes any code. It does so because Claude Code, from v2.1.221 onward, instructs copies made with the `/fork` command to set up a separate worktree first. One case is left out of this rule: when the forked copy edits in place, Claude Code issues no such instruction.